# Timeline: The Last Two Phases of an Earnings Update in the earnings-analysis Skill

The earnings-analysis skill belongs to the earnings-reviewer agent plugin in Anthropic's `anthropics/financial-services` GitHub repository. Its workflow reference, `workflow.md`, ends with two phases that turn finished analysis into deliverables.

**Phase 4: Report Creation (budgeted at 2-3 hours)**

- *Step 13.* Claude is told to use the DOCX skill to build an earnings update report of 8-12 pages. The full page-by-page templates and formatting requirements are kept in a separate file, `report-structure.md`.
- *Step 14, optional.* Where a full financial model already exists for the company from initiation, it is refreshed with the quarter's actual results, revised estimates for future quarters and an updated valuation. A full XLS file is required in initiation reports but not in earnings updates, where the DOCX report is the primary deliverable.

**Phase 5: Quality Check & Delivery (budgeted at 30 minutes)**

- *Step 15.* Before publishing, the report is verified against a checklist with five areas: Content, Formatting, Accuracy, Citations and Timeliness. Citations is marked mandatory.
- *Step 16.* The user receives `[Company]_Q[X]_[Year]_Earnings_Update.docx`, all PNG/JPG chart files for reference, and an updated XLS model if one is maintained. A brief summary goes with them. It gives the result (BEAT / INLINE / MISS) with revenue and earnings per share (EPS), three key takeaways, updated versus prior fiscal-year revenue and EPS estimates, the rating (MAINTAINED / RAISED / LOWERED), and the new versus prior price target with upside.

The repository's README describes such output as draft analyst work product for review by a qualified professional, not investment advice.